**Matching the tool to the goal: history management in Claude API agent loops**

An agent loop on the Claude API resends its growing conversation on each turn, so bulky tool results compound. The available remedies serve different goals, and all of them assume a deep loop with heavy accumulating results. A short loop never triggers them, and the machinery is pure overhead there.

If the goal is room in the context window, the tool is context editing, which clears old tool uses or thinking on the server. It is a mistake to budget it as a saving. Each clearing pass rewrites the cached conversation and so works against prompt caching. In the run Anthropic measured, it cost more than it saved.

If the goal is a lower bill on a lengthy session, the tool is compaction, a server-side edit that summarizes the conversation and carries on from the summary. Session length decides the payoff: Anthropic's long measured run came out roughly a third cheaper, and its short run saved nothing.

If the goal is to shrink a phase that has finished, client-side pruning collapses old tool results into one-line extracts. On models that run the preserved-thinking check, which compares the conversation as sent, that rewrite invalidates every later thinking block.

If the goal is to keep bulky intermediates out of the main conversation altogether, a subagent runs a self-contained step in a nested loop, optionally on a cheaper model, and hands one line back. Two limits apply. The subagent begins with a fresh prefix and shares no cache with its parent, and delegation is the wrong choice when the deciding model needs those intermediate results to judge well.